**CMEK key deletion in Azure Key Vault**

A CMEK key (customer-managed encryption key) held in Azure Key Vault must keep existing for the Claude data it protects to stay recoverable. Delete it, and Anthropic has no way to bring that data back. Switching away from the key isn't an escape route either: after it's attached to a Claude Platform workspace, or added to a Claude Enterprise organization, it can be neither removed nor exchanged for a different key.